Sixty, 24 and 7 are the default bucket limits of Claude Platform's legacy usage report, where a bucket is one fixed interval of aggregated usage. The 60 applies to one-minute buckets, whose ceiling is 1,440. The 24 applies to hourly buckets, which top out at 168. The 7 applies to daily buckets, with a maximum of 31. Which pair of limits holds depends on the query parameter `bucket_width`, set to `1m`, `1h` or `1d` on `/v1/organizations/usage_report/messages` in the legacy Usage and Cost API for Claude Console organizations.